**How to branch on `stop_reason` with the Claude Python SDK**

Before your code reads the text of a Claude Messages API response, it should read `stop_reason`, the field that says why generation ended. This example handles three values for a request to `claude-opus-5-6`. The `weather_tool` definition and the `execute_tool` function belong to your application.

```python
client = anthropic.Anthropic()
response = client.messages.create(
    model="claude-opus-5-6",
    max_tokens=1024,
    stop_sequences=["END", "STOP"],
    tools=[weather_tool],
    messages=[{"role": "user", "content": "What is the weather in San Francisco?"}],
)

if response.stop_reason == "max_tokens":
    print("Response was cut off at token limit")
elif response.stop_reason == "stop_sequence":
    print(f"Stopped at sequence: {response.stop_sequence}")
elif response.stop_reason == "tool_use":
    for block in response.content:
        if block.type == "tool_use":
            result = execute_tool(block.name, block.input)
            # Return result to Claude for final response
```

1. **Handle truncation.** The value `max_tokens` reports that the output ran into the ceiling in your own request, 1024 here. What you received is incomplete, and another request can continue it.
2. **Identify the matched string.** The value `stop_sequence` reports that one of your custom strings ended generation. This request supplies two, so the response's separate `stop_sequence` field tells you whether `END` or `STOP` fired.
3. **Run the tools.** The value `tool_use` hands work to your code. Check every content block, run each `tool_use` block from its `name` and `input`, and return the results to Claude.

The third branch seldom needs to be written by hand. For most tool use implementations the recommended choice is the tool runner, which executes tools, formats their results and manages the conversation automatically.

One exception covers the first and third branches. When a request enables Resumable Messages (beta), a single turn can span several requests and the tool calls can sit in earlier responses of that turn. Such requests follow the Resumable Messages procedure instead.